An engineer at an e-bike fleet company keeps two copies of self-hosted Claude Managed Agents: a quickstart install on her laptop and a Kubernetes deployment for the fleet's agents. She wants the same alert emails from both and tries to edit the same place twice.

The location differs. Her laptop copy uses the quickstart's mock sign-in provider, so its `mail` and `console` settings go in `compose.config.oidc.yaml`. On Kubernetes, they go under `config` in the `server` block that already exists:

```yaml
server:
  config:
    mail:
      host: smtp.example.com
      from: cma-server@example.com
      recipients:
        - alerts@example.com
```

She merges these lines into the current block rather than adding another `server` block. Helm keeps only the last of two blocks with the same name and shows no error, so a duplicate would silently discard the earlier one.